**Two ways to review a Managed Agents agent before production**

A team preparing to put a Claude Managed Agents agent into production can check the agent's configuration against the security guide that Anthropic publishes. There are two ways to do that review.

*By hand.* Someone opens Anthropic's security guide and reads it line by line, checking each line against the agent's configuration. The comparison is the reader's own work from start to finish.

*With Claude Code.* Someone runs a single command in Claude Code:

```
/claude-api managed-agents-secure
```

The command compares the agent's settings with the same published guide. Anthropic's changelog describes the difference this way: "Before an agent goes to production, you get the check in one command, instead of reading the guide line by line against your configuration."

Both routes use the same standard, Anthropic's published security guide, and both look at the same thing, the settings of the Managed Agents agent. They differ in who does the matching: a person reading through the guide, or the Claude Code command.

The changelog entry on claude.com that announces the command gives its account type as API.